**Help desk notes: Claude Code messages that trace back to organization settings**

When a colleague reports that Claude Code refuses a model or runs it differently than requested, ask for the exact message and sort it as follows.

1. **Model selection is restricted.** `Model ... is restricted by your organization's settings` and `Model ... is not available. Your organization restricts model selection.` both mean that organization settings block the choice. Keep these apart from `Model switch ... blocked by a PreModelSwitch hook`, where a PreModelSwitch hook is what stopped the change.

2. **Effort is limited.** An organization can cap the effort level for a model. The user sees `Your organization limits effort for <model>, so Claude Code is using '<level>' instead of '<level>'`. File `API Error: 400 Invalid effort level` under organization effort limits too.

3. **A data setting blocks the model.** Three messages fall here, and each leads somewhere different:
   - `In order to access this model, your organization or workspace must have data retention enabled`: switch to a model that is available under ZDR (zero data retention).
   - `data retention mode ... is not available for this model`: this concerns data retention on Amazon Bedrock.
   - `Access to this model requires data sharing to be enabled`: this concerns data sharing on Agent Platform.

For the third group, note which platform the colleague uses, since the Amazon Bedrock message is about retention and the Agent Platform message is about sharing. These Claude Code messages apply in the CLI, the Desktop app and cloud sessions alike.